Priya runs IT for a logistics firm and pushes an internal ticketing connector to staff laptops. Her first draft pasted a login token straight into the configuration, but the token is a secret and it expires quickly.

Claude Desktop on 3P handles this with a headers helper. On the server's entry in `managedMcpServers`, the list of MCP servers deployed to users' devices, she sets `headersHelper` to an executable. That program prints the request headers to stdout as a flat JSON object. The key has no default.

```json
{
  "name": "ticketing",
  "transport": "http",
  "url": "https://tickets.example.corp/mcp",
  "headersHelper": "/opt/corp/bin/corp-sso-token"
}
```

That path suits macOS and Linux devices. The entry's `headers` key is the wrong place for the token, since it is meant for values that aren't secret. Short-lived credentials belong in a helper script.